To question the documents of a single Filevine matter without opening the LOIS console, a user can put the question in Claude instead, and the answer that comes back is drawn from that matter's documents. This is the job of the LOIS connector for Claude, which links Claude to Filevine's legal AI assistant, LOIS. Only users who have a Filevine account with the LOIS product can use it.